**Plain, redacted or failed advisor output**

Output of the `advisor` server tool appears in one of three forms in the input messages of Claude's beta Messages API. Plain output is a `text` string inside an `advisor_result`. Redacted output is an `encrypted_content` string inside an `advisor_redacted_result`. A failure is an `advisor_tool_result_error`. An optional `stop_reason` can accompany either of the first two. The chosen form fills the required `content` field, alongside a required `tool_use_id` and an optional `cache_control`, of a block typed `advisor_tool_result`.